While reviewing logs, a site reliability engineer at a school district notices her Slack bot occasionally answering a repeated Anthropic notification with an error code, and she wonders if something is broken. Her bot is the Slack bridge for Claude Managed Agents from Anthropic's claude-quickstarts repository, and the behaviour is deliberate.

Anthropic resends failed webhook deliveries under the same top-level `event.id`. When such a duplicate arrives while the first attempt is still running, the bridge responds with 503, not 204. Acknowledging it with 204 would mark the event delivered at a moment when nobody yet knows whether the first attempt will succeed. Because any response other than 2xx triggers a retry, the 503 keeps the event alive until the outcome is settled. If the first attempt throws, a later retry can still be processed and the Slack reply posted.